Padding a patch with extra edits is tempting when the remaining mistakes of a Claude-powered app are each too cheap, in score terms, to rise above the eval's chance variation (its noise floor). A fix can recover only what the affected cases currently lose, so no single behavior can yield a detectable gain. The right step in eval hill-climbing is to leave the change uninflated and categorize the failures straight away. This condition is treated as a stall.